Building a front-page template for new stock coverage, a desktop publisher asks the analysts what goes below the headline and how to tell reported numbers from forecasts. The quality checklist in the initiating-coverage skill, in the equity-research plugin of Anthropic's anthropics/financial-services repository, answers both. Page 1 of an initiation report includes 3-4 paragraph-length bullets, each using the ■ character and a bold header. It also includes a financial and valuation metrics table with 2-3 years historical and 2 years projected. Years in that table carry an "A" suffix for actuals and an "E" suffix for estimates, and the checklist's formatting items require the same notation for all years in the report. Every visual on page 1 needs a source line, so the template should leave room for one.